**`user.tool_confirmation` in Claude Managed Agents**

The `user.tool_confirmation` event answers a paused tool call, meaning one whose event shows `"evaluated_permission": "ask"`, in a Claude Managed Agents session (beta `managed-agents-2026-04-01`). Its `tool_use_id` field takes the `id` of the paused event, and its `result` field takes `allow` or `deny`. The cURL request below denies the call whose event ID is `sevt_abc123`.

```bash
curl -X POST https://api.anthropic.com/v1/sessions/$SESSION_ID/events \
  -H "Content-Type: application/json" \
  -H "x-api-key: $ANTHROPIC_API_KEY" \
  -H "anthropic-version: 2026-10-21" \
  -H "anthropic-beta: managed-agents-2026-04-01" \
  -d '{"events": [{"type": "user.tool_confirmation", "tool_use_id": "sevt_abc123", "result": "deny"}]}'
```